**Per-tier status in a user profile**

Three tiers labeled `a`, `b` and `c`, each marked `"inactive"`, appear in the sample user profile returned by the Claude API's beta Get User Profile endpoint. They are nested under `tiers` inside an entry called `cyber`, which also has a `requirements` field (null in the sample) and a separate `status` field (`"active"`). Next to `cyber` is a second entry, `efs`, set to null. The top-level object that contains both entries is `programs`.